Aisha freelances on websites for local restaurants, and a client has asked for a small fix to a reservation form. She has never used an AI coding tool and has set aside this morning to try one on the job. Her worry is spending the whole morning reading and ending with nothing to show.

Claude Code, Anthropic's agentic coding tool for the terminal, has a short first-day path from zero to a working session, in three steps. First, install Claude Code. Second, sign in. Third, ship a first change. For Aisha, the reservation form fix is a natural candidate for step three. Claude Academy lists this path under "Your first day," linking to a guide on code.claude.com.